**Q: Can Claude Code still start the shortcuts I saved in the Claude in Chrome extension? I used `shortcuts_execute` for that. Also, do long `javascript_tool` outputs always get written to a file?**

Both things changed in Claude Code 2.1.319 (November 6, 2026).

That release removed `shortcuts_list` and `shortcuts_execute` from Claude Code's built-in Claude in Chrome tools. Those two tools listed and started shortcuts saved in the extension, so prompts or workflows that name them need updating.

For `javascript_tool`, the release made results of up to 60,000 characters stay in the conversation instead of being saved to a file. An output of 40,000 characters, for example, remains inline on 2.1.319 or later.